**Telling who installed a mod and what it calls in Claude Code**

A JavaScript policy mod deciding whether to admit another mod, a plugin that executes code, usually asks two questions. Was it installed by a person? Such mods always report the value `user`, the other possible positions being `prepend`, `append` and `builtin`. Which mods API methods does its code invoke? Those come as names like `process.spawn`, so matching against `$.process.spawn`, the form shown by `claude plugin validate`, would fail. In Claude Code's `plugin.register` event, the first answer is `e.tier` and the second is `e.uses.calls`.